**Finding when a traffic spike happened**

*Our Claude API traffic jumped sometime yesterday. Can I drill down finer than a whole day?*

You can. The Usage page in the Claude Console (platform.claude.com/usage) breaks API usage down by model, by date/time, and by API key. For finer time detail, click into the bars on its bar chart, which gives you hour and minute granularity. To track down your spike, click into yesterday's bar, find the hour and minute when traffic rose, and then use the model and API key breakdowns to see where it came from. You need the Developer, Billing, or Admin role to view the page.